**Decision guide: does the YouTrack plugin for Claude fit the task?**

Three questions help a team decide whether the YouTrack plugin, offered in the Claude marketplace under the line "Plan and track work in YouTrack," suits what it wants to do.

**1. Is the prerequisite met?**
The plugin requires automatic OAuth client registration in YouTrack. OAuth is an authorization standard, and this form of client registration is the one requirement that the marketplace entry states. A team should confirm it in YouTrack before judging anything else.

**2. Is the task among the stated uses?**
The marketplace entry describes what connecting Claude to YouTrack is for. A task fits when it belongs to one of these:

- finding and summarizing issues
- creating and updating work
- managing assignees, links, tags and comments
- logging time
- searching or updating knowledge base articles

**3. If the task involves the knowledge base, which tool applies?**
A tool is a named operation that the plugin makes available to Claude, and four of them are devoted to knowledge base articles. When the goal is to discover which articles cover a topic, the matching tool is `search_articles`. Reading a particular article corresponds to `get_article`. Revising an existing article is the purpose of `update_article`. For an article that does not exist yet, the plugin has `create_article`, so its article tools include creation even though the entry's summary sentence mentions only searching and updating.